Thinking display is the option that governs whether a Claude API response carries thinking text. Its default is omitted on Fable 5/5.1/5.2, Mythos 5/5.1/5.2, Opus 4.7+ and Sonnet 5+, which leaves the thinking text empty on those models. Visible thinking is opt-in. A Java request gets it by setting the display to `ThinkingConfigAdaptive.Display.SUMMARIZED` while building the adaptive thinking config:

```java
.thinking(ThinkingConfigAdaptive.builder()
    .display(ThinkingConfigAdaptive.Display.SUMMARIZED)
    .build())
```